Anthropic's October 22, 2026 article "Building agents: When to fold subagents into your main agent loop" holds that more of a system's subagents can become skills and tools as models get more capable and agents get longer running. A subagent here is an agent with its own context window, tools and instructions, orchestrated by a coordinator. The article adds that a team does not have to make this move in one step.